**Getting complete git history in self-hosted Claude Code sessions**

Fresh clones on a Claude Code self-hosted runner (public beta, Team and Enterprise plans) are fetched to a depth of 50 unless you configure otherwise. When sessions need the repository's whole history, request a complete fetch with `full` or `0`; any positive integer picks a different depth. The control is an environment variable with no matching flag, `CLAUDE_RUNNER_FETCH_DEPTH`:

```bash
export CLAUDE_RUNNER_FETCH_DEPTH=full
```